**How often to show Claude the page**

Five browser actions in one turn don't require five screenshots. Models like `claude-sonnet-5-5` usually request their own look at the end of such a batch by calling `get_page_text`, `read_page` or `screenshot`. An application using the browser use tool (`browser_toolset_20260801`) on the Claude API can also spare a round trip by supplying a current accessibility tree or screenshot unasked. It does so by appending an additional content block to the final result in the batch, skipping back past any tab-management call such as `new_tab`.